# What is left after the response: four retention patterns in the Claude API

When a Claude API call finishes, one of four things has happened to the data a feature used. The pattern explains much of the feature's rating for zero data retention (ZDR, covering Legacy ZDR and the beta EFS ZDR). It explains less about HIPAA readiness, which is rated separately. The ratings below apply to the Messages API and its related endpoints.

**Everything came back in the response.** The advisor tool (`advisor`) returns the advisor model's output in the API response and stores nothing server-side afterward. Threshold compaction (`context_management`) returns its server-side results and round-trips them statelessly through the response. Both are ZDR eligible, and neither is HIPAA eligible.

**A derived artifact lives briefly.** Prompt caching keeps KV cache representations and cryptographic hashes in memory for the cache's time to live (TTL), then promptly deletes them. It is fully eligible for ZDR and HIPAA readiness. Cache diagnostics (`diagnostics`) briefly retains a fingerprint of hashes and token-count estimates for comparison with the next request, which earns "Yes (qualified)" for ZDR and "No" for HIPAA. Neither one stores prompts or outputs.

**The feature depends on storage.** Three features are eligible for neither arrangement:

- Batch processing (`/v1/messages/batches`) needs async storage and retains data for 29 days.
- Programmatic tool calling (`code_execution` tool) is built on code execution containers and retains data for up to 30 days.
- The Files API (`/v1/files`) keeps a file until it is explicitly deleted or reaches its configured expiration.

**A third party may hold a record.** The web fetch tool returns page content in the response and is ZDR eligible but not HIPAA eligible. Versions from `web_fetch_20260209` onward qualify only with dynamic filtering turned off through `"allowed_callers": ["direct"]`. Website publishers might still retain fetched URLs and request metadata under their own policies.